Halfway through requesting zero retention on Claude's most capable models for an internal IT-helpdesk bot, an admin at a telehealth company considers declaring that the organization handles no protected health information (PHI). The bot only resets passwords, so the statement feels harmless. The company holds both a Business Associate Agreement (BAA) with Anthropic and Legacy Zero Data Retention (ZDR).

The admin should stop there. The feature in question is Enterprise Frontier Safeguards (EFS), in beta, which writes encrypted Sealed Safety Data to a customer-owned bucket. A company with both a BAA and Legacy ZDR should use EFS in a new organization.

It should not confirm that its current organization is free of PHI, and that applies to both channels: the Verification Portal and the account team. EFS isn't covered under the BAA, so the helpdesk bot's EFS workspace in the new organization must not receive PHI.